**Filing a Slack thread as a ticket with Claude Tag**

Claude Tag can file a Slack thread as a ticket, using an issue-tracking connection such as Linear, Jira or Asana. The user posts a prompt in the thread where the discussion took place:

```text
@Claude file this thread as a ticket, assign it to the owner we discussed above, and post the link here.
```

That one message asks for three things: creating the ticket, assigning it to the owner named earlier in the thread, and posting the ticket's link back in Slack.